**Does every Claude API call need a beta header for Linked billing?**

*I assumed that once my app uses Linked billing, I have to put the beta header on all of my requests. True? And what's the value?*

That assumption is too broad. Linked billing is in beta on the Claude API, and its beta header value is:

```
user-profiles-billing-2026-10-01
```

The header is needed only on requests that send `billing_policy`. If a request includes `billing_policy`, send `user-profiles-billing-2026-10-01` as the beta header with it. A request from your app that doesn't send `billing_policy` has no need for this header.